# A reply to a colleague who builds on Microsoft Foundry

Hi Priya,

You asked whether the Anthropic SDK's OpenTelemetry tracing, where the SDK emits a span for each request it sends, will work for your summarization job on Microsoft Foundry, and whether it carries over to the agent project you have in mind.

For the summarization job, yes. It calls the Messages API, and that is the one API with SDK tracing listed on every supported platform. The list includes Foundry, Amazon Bedrock, and both Google Cloud offerings. You also don't need to check model names before upgrading: SDK tracing has no model restriction, so moving from `claude-haiku-4-5-20251001` to `claude-haiku-5-5` leaves its availability as it was.

The agent project is a different matter if it uses Managed Agents. Microsoft Foundry lists SDK tracing for the Messages API, with all models, and has no entry for Managed Agents. Three other platforms are in the same position: Amazon Bedrock, Amazon Bedrock (bedrock-runtime), and Claude Models on Google Cloud (Google managed). Changing models won't help, because the limit is in which APIs the platform lists.

You mentioned that your group has AWS and Google Cloud accounts too. Read the offering names closely, because each cloud has options on both sides of the line. On AWS, SDK tracing of Managed Agents is listed for Claude Platform on AWS, and not for either Bedrock offering. On Google Cloud, it is listed for Claude Models on Google Cloud (Anthropic managed), and not for the Google managed one.

My suggestion is to leave the summarization job where it is and to pick the agent project's platform before anyone writes its tracing setup.

Best,
Tomasz